A reminder to someone who pays late again and again can be firm while staying professional. No threats and no caps are the two limits named for that tone, and keeping within them is listed as one reason the email works. Anthropic's Small Business plugin sets this out in the firm reminder example of its invoice-chase skill, found in the anthropics/knowledge-work-plugins GitHub repository.